More than 10,000 global enterprises is the scale at which natural language delivery of data is enhanced, by the account of an Anthropic customer case study. The same account reports faster time-to-insight, achieved with Claude running on governed customer data. The company behind both outcomes is Snowflake, a large software company that uses the Claude Platform.